# Before and after the retirement date: a timeline for Claude Managed Agents

Claude Managed Agents (beta) never moves an agent to a newer model by itself. The date that matters is the retirement date published on the Model deprecations page, and every change should be finished before it. The timeline below follows a team that runs one agent, several long-lived sessions and one scheduled deployment, which starts sessions on a schedule.

**Ahead of the date.** This is the window for updating the agent, moving the deployment to the new agent version and replacing sessions that would outlive the model.

**First turn after retirement.** A user sends a message to a session that was created weeks earlier on the now-retired model. The turn fails with a `session.error` event of type `model_request_failed_error`, and so does each new turn after it. Updating the agent at this point doesn't help that session, since an existing session can't change its model. The work continues in a new session created with the updated agent.

**First scheduled run after retirement.** If the deployment still points at the old agent version, the run fails. The damage extends past that run, because the deployment stops starting sessions. The remedy is to move it to the new agent version.

**While the agent is still outdated.** One route to a working session remains. A session override, meaning a model given at session creation, replaces the agent's own retired model for that session when it names a supported model. The effect is limited to that session. An override that names a retired model returns a 400 error, as does a request that sets a retired model on an agent.

Amazon Bedrock users should expect parts of this to apply differently.